Get RBAC Group Claude Code Managed Settings is an endpoint in the Claude API that retrieves the Claude Code managed settings of a single RBAC Group. Its method and path are:

```
GET /v1/organizations/claude_code/managed_settings/rbac_groups/{rbac_group_id}
```

The `{rbac_group_id}` segment identifies which of the organization's RBAC Groups to read. This endpoint belongs to the Claude Code Managed Settings API. That API is in beta, and only Claude Enterprise organizations can use it.